A business-name generator has a "wildness" slider wired to `temperature`, a "think harder" checkbox that sets `budget_tokens`, and a trick that begins Claude's answer with "1." to get a numbered list. All three worked on Claude Haiku 4.5. On Claude Haiku 5.5, requests fail.

The release notes of October 7, 2026 warned that code written for Claude Haiku 4.5 can break on Claude Haiku 5.5 (`claude-haiku-5-5`). Each of these can return a 400 error:

- the sampling parameters `temperature`, `top_p`, and `top_k`
- manual extended thinking, set with `budget_tokens`
- assistant message prefill, where the request writes the start of Claude's reply

The developer removes all three from the request, since any one of them can cause the failure. Adaptive thinking is on by default on Claude Haiku 5.5, and the model supports the effort parameter.